Forty proteins changed in Amadou's proteomics run, and a bare list tells him little. He wants to see which of them interact, which pathways they share, and whether any are linked to disease. So far he has been sketching connections on a whiteboard.

The ToolUniverse integration gives Claude research tools and APIs for these questions. STRING provides protein-protein interaction networks. KEGG offers pathway and disease information, and Reactome is a biological pathway database. InterPro covers protein families and domains, while OpenTargets provides target-disease associations.

Amadou installs the ToolUniverse desktop extension from inside the Claude Desktop App, shares the protein list with Claude, and asks how its members connect. Because these are external services owned by third parties, ToolUniverse bears no responsibility for their accuracy, completeness, or continued availability.